`stack_frames` is an attribute of the diagnostic log records that Claude for M365 sends to a custom OpenTelemetry collector. It holds up to three stack frames, each made of a function name, a script file or URL, and a line number, without the error message. By default the add-in cuts each URL down to its scheme, host, port, and path. A `pane_crash` record can also carry `code_position`, `code_positions`, and `react.component_positions`, which give the file name, line, and column in the add-in's own script files where an uncaught error happened.